**Q: Does the response from archiving a workspace include its geo settings? Where?**

Look under `data_residency`. The `BetaWorkspace` object returned by Archive Workspace (`POST /v1/organizations/workspaces/{workspace_id}/archive`), part of the Claude API's beta organization API, contains this nested object. In Anthropic's example response it has three keys: `allowed_inference_geos` is `"unrestricted"`, `default_inference_geo` is `"global"`, and `workspace_geo` is `"us"`.

```json
"data_residency": {
  "allowed_inference_geos": "unrestricted",
  "default_inference_geo": "global",
  "workspace_geo": "us"
}
```

These values come from the example workspace, so read the actual values from the response for your own workspace.